**Q: I work mostly with heart samples. My understanding is that some cell types just carry more mitochondrial reads, so QC shouldn't treat every tissue the same. Does Anthropic's single-cell QC skill agree?**

Yes. The best practices of the single-cell-rna-qc skill, in Anthropic's bio-research plugin, say that single-cell RNA-seq QC should consider dataset-specific factors, since some tissues naturally have higher mitochondrial content. Neurons and cardiomyocytes are its examples. One of the skill's custom workflows applies this idea, giving neurons a looser mitochondrial-percentage cutoff than other cells (it assumes `cell_type` metadata exists):

```python
neurons = adata.obs['cell_type'] == 'neuron'
other_cells = ~neurons

neuron_qc = apply_hard_threshold(adata[neurons], 'pct_counts_mt', 15, operator='>')
other_qc = apply_hard_threshold(adata[other_cells], 'pct_counts_mt', 8, operator='>')
```

`apply_hard_threshold` comes from the skill's `scripts/qc_core.py` and returns a boolean mask.